**Keeping your standards for the next task**

After refining review drafts with Claude Cowork, a manager can preserve those practices so that later runs apply them. It takes a few minutes of conversation and a request like this:

```
Make what we've done in this task so far into a skill, or edit the /performance-review skill with my feedback.
```

The outcome is either a new skill saved from the task or a customized version of `/performance-review`, the Human Resources plugin's skill.